A bundle in Claude Tag is a set of access that applies to all of Slack, a workspace or a channel. Verifying that it is live starts in admin settings: the bundle's page should list the new place under **Where it applies**, and the place's page should list the bundle as a row in its **Claude's access** table. Next, run a test task in the pilot channel. It should use the bundle's connections, and the action should appear in the connected service's audit log under your service account.